`slab/` and `safeguards-data/slab/` are the places to watch in a customer-owned Amazon S3 bucket used with Enterprise Frontier Safeguards (beta). Looking for new objects under either one while you send requests is how you notice a failure. The Admin API fields `healthy` (latest check passed or not) and `last_checked_at` (time of that check) should not be relied on alone for this.